**Sending a message through Zoom Contact Center**

To send a message with the Zoom Contact Center API, a client makes a POST request to the `/contact_center/messages` path under the base URL `https://api.zoom.us/v2`. The endpoint inventory in the Zoom plugin for Claude calls this operation `SendaMessage` and places it under the Messaging tag, where no other operation appears beside it.

```
POST https://api.zoom.us/v2/contact_center/messages
```